**Q: Two of my sessions edited the same artifact, and the second publish failed. I spotted `force` in the TypeScript Agent SDK's `ArtifactInput` type. Should it just be on all the time?**

No. `force` is a last-resort overwrite on the `Artifact` tool, and it throws away the newer version that the other session published. It belongs in a call only when the user explicitly asks to discard that version.

The normal recovery loses nothing. When a publish hits a conflict, the failed call returns the newer content. Claude merges its own changes onto that content, or re-reads the artifact, and then publishes again.

`Artifact` is off by default in Agent SDK sessions, and publishing a hosted page needs every artifacts availability condition, which API-key sessions don't satisfy.